When several people work in one shared tracker at once, having to reload the page to see what others just changed gets in the way. Ask Claude to make everyone's changes appear as they happen, without reloading. The request applies to a custom artifact in Claude, an interactive page such as a tracker or planner, that you have shared with your team.